Lucía's expense lookup began as an ordinary Python function, `check_policy(category, amount)`, which returns a dict. She wants Claude to call it from an agent and needs to know what shape the function must take.

In the Claude Agent SDK for Python, the function under the `@tool` decorator is called the handler. It is async, it receives a single `args` dict in place of separate parameters, and it returns `{"content": [{"type": "text", "text": ...}]}`. Her result dict goes into the text field as JSON:

```python
import json
from claude_agent_sdk import tool

@tool(
    "check_policy",
    "Look up the expense policy for a category. Returns the approval limit.",
    {"category": str, "amount": float},
)
async def check_policy_claude(args):
    limits = {"meals": 75.0, "travel": 500.0, "software": 200.0, "other": 50.0}
    category, amount = args["category"], args["amount"]
    result = {
        "category": category,
        "limit": limits.get(category.lower(), 50.0),
        "requires_receipt": amount > 25.0,
    }
    return {"content": [{"type": "text", "text": json.dumps(result)}]}
```

The keys she reads from `args` are the ones declared in the schema.